Claude Sonnet 5.6 is listed for classifier refusals in the Messages API on Amazon Bedrock (bedrock-runtime), Claude Platform on AWS, Claude Models on Google Cloud, Microsoft Foundry (hosted on Anthropic) and Microsoft Foundry (hosted on Azure). On each, the status is Available. A classifier refusal means that a safety check running on the request or the response has declined it. The model's only gap is Amazon Bedrock, the platform that is distinct from the bedrock-runtime one.